**Q: So I run my shop on a tool that doesn't appear in the connector list for the skill I want in Anthropic's Small Business plugin. Am I just out of luck, or is there a way to bring it in?**

There is a way. The plugin's connector map calls its lists "the tested paths, not a wall." When an owner asks a skill to use a tool that isn't listed for it, the `smb-router` skill sends the request to `build-connector` first. That skill checks the connector directory and then connects through Zapier. Once the connection exists, your tool joins the skill like any other optional connector, and it is subject to the same approval gates as the listed ones.